`type: "agent_with_overrides"` marks an `agent` value that replaces parts of an agent's configuration when a Claude Managed Agents session is created. Five settings are open to override: `model`, `system`, `tools`, `mcp_servers` and `skills`. The object carries the agent's `id`, while `version` may be left out. The changes apply to the new session alone.

```ts
// TypeScript SDK
const session = await client.beta.sessions.create({
  agent: {
    type: "agent_with_overrides",
    id: agent.id,
    system: "You review pull requests for missing tests.",
  },
  environment_id: environmentId,
});
```